**I keep tweaking the email drafts before I send them. Do those changes go anywhere, or will I be fixing the same thing next week?**

They are meant to be recorded. The inbox-manager skill in Anthropic's Small Business plugin tells Claude to treat every owner edit as data: ask what the change was about if it isn't obvious, then append it to the shared voice profile so that a correction made once is never needed twice. According to the skill's reply-drafting reference, this skill produces more owner edits than any other in the plugin. Its example entry looks like this:

```
Updated: 2026-08-02 — cut "Sorry for the slow reply" from routine answers.
         Ray: "I wasn't slow, don't say I was."
```